# The `ui-toolkit/web` Skill in the Zoom Plugin for Claude

Among the partner-built plugins in Anthropic's `anthropics/knowledge-work-plugins` repository is the Zoom plugin, which helps Claude plan, build and debug Zoom integrations. One of its skills, `ui-toolkit/web`, holds background reference material on the Zoom Video SDK UI Toolkit, a pre-built video interface library for the web.

The skill is marked `user-invocable: false`. It is meant for a later stage of the work, after a request has already been routed to a web video workflow and the developer wants prebuilt React UI in place of a fully custom Video SDK interface. Its trigger phrases include "ui toolkit", "zoom ui", "prebuilt video ui", "video conferencing ui" and "uitoolkit".

That ordering matters because Zoom also offers a Meeting SDK. When a user might still need the Meeting SDK, the skill directs Claude to prefer another skill, `choose-zoom-approach`, before turning to UI Toolkit material.

Although its description mentions React, the skill presents the toolkit as framework agnostic: it works with React, Vue, Angular, Next.js and vanilla JS. The skill also calls it highly customizable, since a developer chooses which features to enable and can customize themes. Chat, screen share, settings and virtual backgrounds come included.

The skill also says where the toolkit stops being the right tool. It points developers to the raw Video SDK, used without the toolkit's ready-made interface, when they need complete control of a custom UI, are building a non-standard video experience, need access to raw video or audio data, or want to write their own rendering pipeline.